**Textbook passage: large strict tool sets in long conversations on Claude Opus 5.6**

Strict tool use, enabled with `strict: true` on a custom tool, ties the tool's input to its JSON schema. Claude 5.5 and earlier models accept 20 strict tools per request. Claude Opus 5.6 accepts 256 and does not apply the limits on optional and union-type parameters, although the remaining JSON Schema limitations continue. A help-desk agent with 90 tools can therefore make each one strict if its schema fits those limitations.

Timing the schema work is the harder question. Claude Opus 5.6 expects append-only conversations: on receiving a thinking block back, the API verifies that the preceding system prompt, tools and messages have not changed. Altering a tool's schema, even to strip a nonstandard keyword, counts as an edit, and a failed check returns a "bound to a different conversation" 400 error by default. New conversations are the best place for such changes.

Strictness also doesn't remove the need to handle failure. On rare occasions the response doesn't match the schema, and Claude Opus 5.6 can report the stop reason `schema_enforcement_failed`, which applies to structured outputs too. Amazon Bedrock returns an error instead. The stop reason is new to developers arriving from Claude Opus 5.5, Opus 5, Opus 4.8, 4.7, 4.6, 4.5 or 4.1, or from Claude Sonnet 5.5 or Sonnet 5, so they should install the latest SDK version and revise their response handling to discard such a response and retry a few times at most.

Streaming adds one more case. A tool call is finished only once its `content_block_stop` event has arrived. When the event never comes, the agent neither runs the call nor sends it back, and the stream can conclude with an `error` event.